**"The microphone stopped sending audio" in VS Code: did my half-finished prompt get sent?**

*I was dictating a long request in the Claude Code VS Code extension when `Dictation error: The microphone stopped sending audio` appeared. I'm worried Claude started acting on half a sentence, or that I lost everything I said.*

Neither happened. When the Claude Code VS Code extension shows that error, whatever words voice dictation had recognized up to that point remain in the prompt box, and the extension does not send them. You can read them over there before doing anything else. To have another go at recording, click the microphone button.